`BetaManagedAgentsWebFetchToolConfigParams` illustrates how Go, Java, C# and PHP code builds overrides for the built-in tools of Claude Managed Agents: each `configs` entry of `agent_toolset_20260401` comes from the type dedicated to its tool. Code in these four languages that was written against an SDK where all tools shared one config type must update how it constructs entries. Disabling `web_fetch` looks like this in C# and in PHP:

```csharp
new BetaManagedAgentsWebFetchToolConfigParams { Enabled = false }
```

```php
BetaManagedAgentsWebFetchToolConfigParams::with(enabled: false)
```